Some tools are complex to call: their inputs nest objects inside objects, include parameters that may be left out, or depend on an exact format. For such tools, a developer using the Claude API can show Claude concrete, valid inputs in addition to the schema and the written description. The samples go into an array on the tool definition named `input_examples`. Supplying that field is optional, and a tool definition is complete without it.